The head of operations at an airline's maintenance division asks for a monthly slide on how widely staff use Claude Enterprise and what it costs. A data engineer has been assembling it from team surveys and wants real numbers in the company's reporting warehouse.

One scope covers the request. A scope is a named permission on an Enterprise Admin API key, and `read:analytics` lets the key read reports from two APIs:

- The Claude Enterprise Analytics API supplies engagement, adoption, cost and usage reports.
- The Usage and Cost Analytics API supplies token usage and cost reports.

The loader can draw adoption figures from the first and token usage from the second with the same key. If the slide should also show each member's spend limit, that key can hold `read:spend_limits` too, since one key can carry scopes from several APIs.